The `inline` form is one of three shapes that `agent` can have on a Claude Managed Agents (beta) `SessionThread`, the object describing a thread. It appears for agents that a workflow or the coordinator defines: the session agent's config without `id`, `version` or `multiagent`, with its own `name`, `description` and `system`. Advisor threads, used when an agent consults an advisor mid-turn, have two fields:

```
{"type": "advisor", "model": ...}
```

Other threads carry a resolved snapshot of the agent config: `id`, `name`, `model`, `system`, `tools`, `skills`, `mcp_servers` and `version`.